Midway through a run over a clinic group's vendor agreements, a procurement lead learns that the first reading pass couldn't finish some documents. He asks whether those contracts are simply left out of his answer.

They are handed on. In the Contract Reasoning skill of Anthropic's experimental Claude for Healthcare plugin, the first pass is run by `sweep.mjs`, which starts one toolless `claude -p` extraction per document or per amendment family. Documents it can't finish fall to reader agents via the coverage gap check. Reader agents are the subagents that perform this rescue pass, and their rows are verified through the engine just as the sweep's rows are.

The rescue has a limit: it picks up unfinished documents, and the skill's README warns that no downstream pass can recover what was never extracted.